A developer building an agent on the Claude API may want many tool calls to happen without each one passing back through the model. One way to get this is to have Claude write a piece of code that invokes the tools itself and to run that code in the Code Execution environment. The Claude API capability that works this way is called Programmatic Tool Calling, abbreviated PTC. It stands in contrast to regular tool calling, where each invocation costs its own model round-trip.